An IT administrator rolling out several Model Context Protocol (MCP) servers keeps a wish list: failures reported consistently, tool lists scoped by capability, and a safe way to hand each server its settings. She wants to know whether any of it is on the maintainers' radar.

All three topics appear on the MCP roadmap last updated 2026-11-16, in the priority area HTTP-Native Transport Unification and Hardening. Beyond its two prioritized deliverables, HTTP over stdio and caching, the maintainers want to look at standardized error handling across all surfaces, capability scoping for tool lists after Specification Enhancement Proposal SEP-2575, and providing servers with configuration options in a secure way. These are intentions to investigate, not firm commitments. To contribute, she can reach the area's Core Maintainers, Kurtis Van Gent and Nick Cooper, on Discord.